**`multiagent.coordinator.agents.agent.version`**

`version` picks the specific version of an agent that a coordinator references in the Anthropic Terraform provider's `anthropic_beta_bedrock_agent` resource (a Managed Agents agent on Amazon Bedrock). If specified, it must be at least 1. When omitted, it stays at the version that was latest when the agent was added, and removing it keeps the current version. An omitted version moves to the latest when `id` or the entry's position in a list changes. To follow new versions, set it to the referenced agent's `version`.

```terraform
agents = [{ agent = { id = var.agent_id, version = 1 } }]
```